Code Mode is an experimental Claude Code feature that isn't available in Claude Desktop. Sessions in the Desktop Code tab start without it, and that holds even if you have turned Code Mode on in your settings. To use it, run the Claude Code CLI in a terminal.